Removing one cluster or host is the Claude Enterprise MCP tunnels procedure for retiring a single install of the tunnel stack when a tunnel runs on several clusters or hosts. The tunnel and its connectors stay in place afterward, and only that install goes away. The procedure applies while at least one other install remains. When the departing install is the last one, you remove the tunnel itself and don't use the single-install steps.